**Q: I've been copying Zoom Rooms endpoint paths out of the Zoom plugin's examples folder. That's the right place to get them, isn't it?**

No. The Rooms API reference, `rooms.md` in the `rest-api` skill of the partner-built Zoom plugin (anthropics/knowledge-work-plugins), splits the jobs differently. It says the `../examples/` folder is for orchestration patterns and should not be treated as canonical for path names. For endpoint discovery and inventory, use `rooms.md` itself. According to the file, its methods and paths are generated from the `paths` object of the official Zoom API Hub document. Take the method and path from the inventory, and turn to the examples for orchestration.